**`github_list_prs` and `slack_send_message` as naming models**

`github_list_prs` and `slack_send_message` show the recommended pattern for tool names in the Claude API: the service comes first, then the operation. Use such a prefix whenever your tools span multiple services or resources. It keeps tool selection unambiguous for models such as `claude-fable-5-2` while the library gets larger. The pattern is especially important when you use tool search. Underscores are permitted by the `name` regex, `^[a-zA-Z0-9_-]{1,128}$`.